**`SessionStore` is a mirror of local disk**

`SessionStore` in the Claude Agent SDK is an adapter that receives copies of transcript data; it does not replace local disk. The `claude` CLI subprocess writes to local disk first, and the SDK then forwards a copy of each batch to the store. What remains afterward depends on how the run began. The local transcript of a fresh session outlives the run. A run that was resumed from the store deletes its local copy at the end, which leaves the store with the only durable copy.